A Claude Code user who wants high-impact actions to pass through an approval gate can find a plugin for that purpose in the Claude marketplace. As its listing describes it, the plugin sorts MCP (Model Context Protocol) tool calls by their level of impact and applies the gates to high-impact actions, while also keeping track of token budgets and maintaining audit logs. The plugin that combines these four jobs is Sosa Governor.